**Q: Unlisted companies work with the S&P Global tear-sheet skill too, just with less data. Have I got that right?**

You have. S&P Capital IQ (CIQ) includes private company data, so the tear-sheet skill in the S&P Global plugin (anthropics/financial-services) has Claude query a private company the same way as a public one while expecting sparser results.

The document changes in three ways. Claude skips stock price, 52-week range, beta, stock performance, consensus estimates and trading comps. It leans instead on the business overview, relationships, ownership structure and whatever financials are available. Finally, it notes "Private Company" prominently in the tear sheet's header.